Claude inside Microsoft 365, the add-in for Word, Excel, PowerPoint and Outlook, fits better than Claude Cowork whenever the work takes place in the Office files themselves. Its role covers two things: editing a document in place, and carrying context from one app to the next, such as from an Excel workbook into a PowerPoint deck.